The Reports tag of the Zoom Workforce Management API has two endpoints, and both are GET requests ending in `/agents`. The operation `listAdherenceAgents` lists agents' adherence data, while `listScheduleAgents` lists all schedule agents. Their paths, as given in the Zoom plugin's Workforce Management reference in Anthropic's `knowledge-work-plugins` repository, are in that order:

```
GET /workforce-management/reports/adherence/agents
GET /workforce-management/reports/schedules/agents
```